**Can Claude just wander into Slack channels on its own? Nobody here remembers adding it to one of ours.**

Claude Tag joins a Slack channel with no recorded inviter through three paths only:

1. A member selected **Add to channel** on a channel that Claude suggested in a direct message.
2. A member selected **Approve and post** on a message Claude drafted in a direct message for a public channel it wasn't a member of.
3. The name of a public channel matches an auto-join channel pattern that an admin set.

Outside these paths, Claude doesn't join a channel unprompted. In all three cases Claude performs the join with its own `channels:join` permission, which is why Slack's audit log shows the Claude app and no person.